# Comparison: device checks and network checks in the Zoom Probe SDK runbook

The file `skills/probe-sdk/RUNBOOK.md`, titled Probe SDK 5-Minute Preflight Runbook, ships in the partner-built Zoom plugin of Anthropic's knowledge-work-plugins repository. It is intended for use ahead of deep debugging. By its own description it is a recommended operational convention, not a required skill file, and `SKILL.md` is the skill's entrypoint.

The runbook asks developers to decide whether they need only device checks, only network checks, or full diagnostics. Its guidance differs between the two kinds of check:

| | Device checks | Network checks |
|---|---|---|
| Input to confirm | Device IDs, required for explicit audio input/output and camera diagnostics | For comprehensive network diagnostics, the strategy for the optional JS/WASM URL override |
| Quick probes | Permissions prompt appears and resolves as expected; devices list includes the expected microphone, speaker and camera; video diagnostic renders to the selected target | Network diagnostic emits stats and a final report |
| Failure and likely cause | No media diagnostics: permissions denied or insecure context. Video failure: renderer/target mismatch or unsupported renderer type | Incomplete diagnostic: timeout, domain or config mismatch |

The inputs differ in strength. Device IDs are a requirement for the explicit audio and camera diagnostics. The JS/WASM URL override is optional, and the runbook's instruction is to verify the strategy for it when comprehensive network diagnostics are in scope. The call signature it lists has parameters named `jsUrl` and `wasmUrl`:

```text
startToDiagnose(jsUrl, wasmUrl, config, statsListener)
```